# A pairing conversation about hosting the browser for Claude

Two engineers are adding the browser use tool (`browser_toolset_20260801`) to a research assistant. With this tool, Claude requests actions and an executor, the team's own code, runs them in the team's own browser.

**Ines:** Could the browser share the application server?

**Tomas:** No. The browser and the executor go in a dedicated container or virtual machine with minimal privileges, cut off from sensitive filesystems and internal networks. Any tool we run beside them gets isolated the same way.

**Ines:** Why so strict for reading articles?

**Tomas:** Any page on the open web can hold text written to manipulate Claude. That's prompt injection. Claude, on a supported model such as `claude-opus-5-5`, sometimes follows instructions in a page even when they conflict with ours. Keeping it away from sensitive data and actions limits what an injection can reach.

**Ines:** So my everyday browser profile is out.

**Tomas:** We use a fresh one with no credentials. If a task can't avoid a login, it gets a dedicated low-privilege account, and a human still confirms account-changing actions.

**Ines:** And outbound traffic?

**Tomas:** A domain allowlist, enforced at the network layer. Loopback, link-local, and private ranges stay blocked unless the task needs them. The sites Claude visits see our executor's network identity, because the browser lives in our environment.

**Ines:** Anything outside infrastructure?

**Tomas:** Browser use has risks that standard API features don't, so we explain the relevant ones to end users and get their consent before enabling it in the product.